A block range running from 1 to 2 in a Claude API search result citation refers to a single block, the second one. Counting starts at zero, so position 1 is the second entry in the `content` array of the cited `search_result` block, and the end position is excluded from the range. Only that entry's text appears in `cited_text`. On the `search_result_location` citation object, the range is written with these two fields:

```json
{
  "start_block_index": 1,
  "end_block_index": 2
}
```